**Choosing "fast if possible" or "always standard" for a server-side fallback model**

Suppose a refused fast mode request on the Claude API should move to another model, quickly if that model allows it but without insisting. Leaving `speed` off the fallback entry gives this result under server-side fallback: fast where fast mode exists and has capacity, standard anywhere else. If you never want the fallback attempt at fast speed, write `speed: "standard"` on the entry, which pins that attempt to standard speed.